**Q: I figured each test prompt for my Agent Skill should ask for one clean task so the results are easy to read. Any reason to include long multi-part requests?**

There is one. Your should-trigger eval queries (the prompts labeled as ones that ought to activate the skill) should include single-step tasks alongside multi-step workflows. The multi-step ones test whether the agent can tell the skill is relevant when the task it addresses is buried in a larger chain.

With a CSV analysis skill, for instance, a user might ask for several things in one message, with the analysis as just one step in the middle. A test set made only of single tasks never checks that situation. Keep the short prompts and add longer ones, varying the number of steps and decision points.